**The five values of effort on Claude Sonnet 5**

Effort is a Claude API parameter that tunes intelligence against token spend. Claude Sonnet 5 accepts five levels, in ascending order: `low`, `medium`, `high`, `xhigh` and `max`. With no level specified, the model runs at `high`, a default unchanged from Claude Sonnet 4.6. Moving down the scale gives up some capability in return for faster speed and lower costs. Developers are encouraged to experiment with levels other than the default to tune token usage and intelligence further.